**Q: Two customization questions for Claude Code. Can I plug in my own search command for `@` file lookups? And what do I do if it detects my login shell when I actually work in a different one?**

Claude Code 2.0.65 addressed both. For file lookups, it added the `fileSuggestion` setting, which is for custom `@` file search commands.

For the shell, the release added an environment variable named `CLAUDE_CODE_SHELL`. Setting it overrides Claude Code's automatic shell detection. It is useful in exactly the situation you describe, where the login shell differs from the actual working shell.